**Tracing a pull request or report back to its cloud session**

A reviewer looking at a PR body, commit message, Slack post, or generated report may want to open the run that created it. Claude Code cloud sessions support this because each one has its own transcript URL on claude.ai, which can be included in the output as a link. The session learns its ID, whose `cse_` prefix is swapped for `session_` in the URL, by reading the environment variable `CLAUDE_CODE_REMOTE_SESSION_ID`.